**Q: Just to confirm, if something goes wrong while srt-proxy is getting a decision, it blocks the request rather than letting it through?**

That's right: srt-proxy fails closed. This proxy, part of Anthropic's Sandbox Runtime (srt), holds no policy of its own and sends each request, under a numeric id, to a separate process called the decider. The request is forwarded only if a well-formed allow verdict for that id arrives in time. A minimal allow for request 7 looks like this:

```json
{"t":"verdict","id":7,"action":"allow"}
```

Everything else refuses the request. That includes a deny, a verdict that arrives too late, a malformed frame and a decider that has died.